`&lt;` and `&gt;` replace `<` and `>` in the output that a tool returns through async tools on the Claude Messages API. Real output is untrusted text, so the result also opens with a label that says where it came from. In Python:

```python
return f"Output of the tests of {package}:\n" + output.replace("<", "&lt;").replace(">", "&gt;")
```

Apply the same treatment to an error message that quotes the output. The label repeats the package name, and in a loop like Anthropic's, which calls `claude-opus-5-6`, repeating what identifies the work can help Claude tell calls apart.